Using effort alongside a fixed thinking budget, on a model with no adaptive thinking, is possible on Claude Opus 4.5. There, effort works together with `budget_tokens`, the budget field of extended thinking on Claude Platform. A similar model without the effort option is Claude Haiku 4.5: it accepts the `"enabled"` thinking type, but adaptive thinking and effort are both unsupported on it.